No custom chat code appears in the copilot-kit-ag-ui quickstart, Anthropic's finance assistant built on Claude Managed Agents and CopilotKit. The browser shows the stock `CopilotChat` component wrapped in `CopilotKitProvider`. On the server, one file, `server/src/index.ts`, sets up Express with CORS from `ALLOWED_ORIGINS`, static serving of the built `web/dist` folder when it exists, and a self-hosted `CopilotSseRuntime`. The agent registered in that runtime is an ordinary AG-UI `AbstractAgent` taken from the `@ag-ui/claude-managed-agents` adapter, where it is called `ManagedAgentsAgent`.